Wanting both resumable responses and automatic SDK retries after a refusal forces a choice on Claude's Messages API. Resuming is available through the `resumption` setting of Resumable Messages or through the SDK helpers' automatic resume, and each of those rules out the retry middleware. Check your code for both before installing that middleware, which is called client-side fallback and is in beta. In the Python SDK, its class name is `BetaRefusalFallbackMiddleware`.